# How to turn on the IP allowlist for a Claude organization

IP allowlisting is a beta feature that accepts covered requests to your organization only from IP ranges that you list. Claude Platform organizations and Claude Enterprise organizations both have it, but the page and the button labels differ.

1. **Open the settings page.** For Claude Platform, go to the Security page in the Claude Console at platform.claude.com/settings/security. For Claude Enterprise, open **Organization and access** under **Organization settings** in claude.ai.
2. **Turn on the IP allowlist toggle.** The toggle alone has no effect, because nothing changes until you save.
3. **Enter your networks.** Click **Add entry** in the Claude Console or **Add IP range** in claude.ai. Type one address or range, or several with commas between them, and press Enter. Cover each network that your servers, CI and users connect from, including the one you are on now.
4. **Select the recovery checkbox.** Anthropic recommends **Allow admins to access this settings page from any IP address** in the Claude Console, or **Allow owners to access this settings page from any IP address** in claude.ai. It lets an admin (an owner in claude.ai) repair the list from any location. The cost is that an attacker who takes over such a session could also edit the list remotely.
5. **Click Save and confirm.**
6. **Allow time for the change.** It can take as long as 15 minutes to apply. In a Claude Enterprise organization, connections that are already open, the Office add-ins and Remote Tools can need more time than that.